**Is a request blocked when Inference hooks give no verdict?**

Whether an unanswered request goes through depends on two fields that an organization can read through the Compliance API. Check first whether Inference hooks are only recording verdicts: if so, nothing is ever blocked, and `shadow_mode` is true. Otherwise, a request without a verdict is stopped when `fail_mode` is `fail_closed` and let through when it is `fail_open`. Both fields belong to the `inference_hooks_configuration` setting in the response of GET `/v1/compliance/organizations/{organization_id}/settings`, which appears only while `inference_hooks_enabled` is true and an endpoint has been saved.